**Q: My roommate's lease problem is basically a Contracts hypo. What happens if I bring it up while using the bar prep skill in Anthropic's law-student plugin?**

The `bar-prep-questions` skill in the claude-for-legal repository includes a real-matter check. If a question sounds like a real situation rather than a hypothetical, the skill tells Claude to stop and say that it can't give legal advice, and that the student can't either because the student is not a lawyer yet. Claude then points to an actual lawyer: legal aid, the school's clinic, a lawyer referral service or, if there's money, a private attorney. It still offers to explain the general legal concepts involved, as study rather than advice.